Two request shapes select the thinking mode on Claude Sonnet 5.6, and neither one disables thinking, since the model doesn't allow that. In the first shape, the Claude API request omits the `thinking` field entirely (C# and Go developers know the field as `Thinking`). In the second, the request sends `thinking: {"type": "adaptive"}`. Either way, the mode that runs is adaptive thinking, which is always on for this model version.